To tell the Claude API which Skill to delete, a request places the Skill's unique identifier at the end of the URL, after `/v1/skills/`. The identifier is a string. Its length and format can change in the future, so code should not depend on the pattern that current IDs follow. On the Delete Skill endpoint, `DELETE /v1/skills/{skill_id}`, this value is the single path parameter, named `skill_id`.